**Why the add-in may skip a connector's metadata or a listed authorization server**

An authorization server placed second in a connector's list is never read by the Claude Office add-ins deployed through Bedrock, Vertex AI, Foundry, or an LLM gateway, since only the first item of `authorization_servers` counts. The RFC 9728 protected-resource metadata as a whole also goes unused unless it points at the MCP server's own origin, at the server's path or a parent path. For a server at `https://mcp.example.com/mcp`, a value on another host fails that test. The field the add-in checks is `resource`.